A solutions architect at a logistics company is drawing a diagram for a new agent. He needs to mark two boxes: the place where the agent runs its commands and the internal services it talks to. He asks whose side of the line each box belongs on.

With the two Claude Managed Agents features Anthropic announced on May 19, 2026, both boxes go on the company's side. Self-hosted sandboxes (public beta at launch) cover the environment where the agent executes tools. MCP tunnels (research preview, access by request) cover connections to private Model Context Protocol servers. Anthropic states that both the sandbox and the services the agent reaches run within the enterprise's established boundaries, under its own security and runtime controls. The agent loop that orchestrates the work is a third box, and it stays on Anthropic's infrastructure.